Lena's script counts how many consultants at her firm have merely signed up for a Claude Academy course without starting it. The count is always zero, because her code compares the progress field directly with the text "enrolled".

In a response from List Academy Enrollments, the beta Claude API endpoint at `GET /v1/organizations/academy/enrollments`, `status` is an object that carries its own `type` field rather than a plain string:

```json
"status": {
  "type": "enrolled"
}
```

Lena's fix is to read `status.type`. Values include `enrolled`, `in_progress` (the member has started a lesson) and `withdrawn`, and a separate status object marks a completed course. Any `type` her script doesn't recognize should be counted as not completed.

The endpoint takes an Admin API key with the `read:academy` scope and works for Claude Enterprise organizations only, not Claude Platform (Claude Console) organizations or ones with HIPAA readiness enabled.